A smart-greenhouse app gives its agent a home-grown action that opens the roof vents, with the grower approving calls first. The grower taps Allow, the approval is sent, and the vents stay shut.

In Claude Managed Agents, permission and execution are separate steps for a custom tool, which is a tool whose calls the client application runs. A call needing a decision arrives as an `agent.custom_tool_use` event with `evaluated_permission === 'ask'`. Replying with `user.tool_confirmation` and `result: 'allow'` permits the call but does not execute it. The client still has to run the tool itself.

In the TypeScript SDK, the approval step is:

```ts
await client.beta.sessions.events.send(session.id, {
  events: [{ type: 'user.tool_confirmation', tool_use_id: event.id, result: 'allow' }],
})
```

The app must then run its own vent-opening code. The result of a custom tool goes back in a `user.custom_tool_result` event.